After a three-week trial of tighter controls, a university research computing administrator decides to let staff run their own local tool servers again. She flips the switch back on, but researchers report that only one server starts and the others stay dead.

During the trial she had turned off **Allow local MCP servers** in the Enterprise Admin Console and made an exception for one server, by adding it to an `allowedMcpServers` list in the JSON on the **Claude Code** page. Turning the switch on again doesn't override that JSON. Claude Code still applies it, and local MCP servers that aren't on the list stay stopped.

The place to look is therefore the JSON. For another local server to run while the list exists, she adds it as a `serverCommand` entry with its exact command and arguments.